Following a colleague's tip, Ingrid keeps hovering over the headings in her list of coding conversations, waiting for a sorting button that never shows up. She is a QA engineer trying to find a regression investigation that she archived earlier.

The tip was written for the current layout of the Code tab in Claude Desktop, and Ingrid has the earlier layout, the one where a new session shows the environment above the prompt box. In the earlier layout, the sidebar's session list has a **Filter** icon that is visible without hovering.

Clicking **Filter** lets her arrange the list with **Group by** or **Sort by**. To bring her archived investigation into view, she clicks the same icon, selects **Status**, and then selects **Archived**.